**Where is the eligibility list download button in the Claude Console?**

*I've clicked through every page I can find looking for the EFS eligibility list. I was sure there'd be an export button. Our team also isn't able to call the API. Are we stuck?*

There's no button to find. The Claude Console offers no download for the Enterprise Frontier Safeguards (EFS) eligibility list, and platforms that offer EFS to their customers download it with the API.

You still have a route if you can't use the API. Ask your Anthropic account team for the list and for each new version of it. They send every version as a CSV file together with that version's ID. If your customers apply to Anthropic directly, your platform doesn't get the list.